Dashboards from `/build-dashboard`, a skill in Anthropic's Data Analyst plugin (`data`), draw all of their charts with Chart.js, which is included via CDN (content delivery network). Filter dropdowns update every chart and table simultaneously, table columns are sortable, charts show hover tooltips, and numbers are formatted with commas, as currency or as percentages. All data is embedded directly in the HTML as JavaScript variables, so no external data fetches are required.